**Q: Surely a bigger Claude model always costs more per task than the tier below it? I've been ruling out the top tier on that basis.**

Tier order can't be trusted to give cost order, because the measured cost bands of adjacent tiers overlap. In one program, the top tier at low effort was run twice and came in at about 0.8× and about 1.5× the per-run cost of the mid tier at medium effort. It solved more cases in both draws. Mind the limits of that evidence: the mid-tier figure was a single draw, and the top tier landed on both sides of it, so it shows overlap and not that the top tier is reliably cheaper. Measure the higher tier at low effort on your own eval before excluding it.